**Q: So in the Claude Security plugin, a finding can't be marked "not confirmed" while the record also says its exploit is still reachable. Have I got that right?**

Yes. `patch_artifacts.py`, the script in the Claude Security plugin for Claude Code that renders products from the `patches.json` fix record, refuses `confirmed` false beside a `still_reachable` attack path. The first value says the pre-change code defeats the finding's exploit, and the second says the exploit works by another route. The script also refuses a `confirmed` value that is not true or false, or that is false on a unit that is not declined. The plugin's patch specification says a refusal is to be corrected and the script rerun, never worked around.